Multiply to shrink the image, divide to restore the click: one number serves both directions in a Python integration of the Claude API computer use tool.

```python
import math

width, height = 1512, 982
scale = min(1.0, 1568 / max(width, height), math.sqrt(1_150_000 / (width * height)))
scaled_width, scaled_height = int(width * scale), int(height * scale)  # 1330, 864


def to_screen(x, y):
    return x / scale, y / scale
```

The `1.0` prevents enlargement, and the other two terms enforce the long-edge and total-pixel caps. For this 1512x982 screen the pixel total decides, giving a scale factor near 0.88. The constants fit models earlier than Claude Opus 4.7; Claude Opus 4.7 and later models should be sized to their visual-token limit instead.